"The enterprise guide to securing coding agents," Anthropic's November 23, 2026 guide, lists six questions that leaders can ask to verify a coding agent is enterprise ready:

1. Does the model refuse when it should?
2. Are actions automatically inspected outside the model before they run?
3. Is blast radius bounded by the environment?
4. Can policy be locked centrally?
5. Is the code the agent writes secure?
6. Can you reconstruct an incident?

Each question comes with a reason to care, a good answer and a weak answer.